**I'm handling failures from the Claude API call that fetches Message Batch results, and I've been checking `error.type` for `cmek_key_disabled`. It never matches. Am I looking in the wrong place?**

Yes, that's the wrong field. For the Retrieve Message Batch results endpoint (`GET /v1/messages/batches/{message_batch_id}/results`), a specific code such as `cmek_key_disabled` is the value of `error.details.error_code` in the response body. Go into the `error` object, then `details`, then read `error_code`.

That field also carries the endpoint's other two listed codes, `claude_code_key_creator_not_member` and `organization_on_hold`. Each of the three arrives with HTTP status 400. Point your comparison at `error.details.error_code`, and keep a fallback branch as well, because the endpoint can also return the Claude API's general HTTP errors.